**From a failed switch back to a fresh attempt**

Getting a Claude Enterprise MCP tunnel host onto its new connect token after a failed Docker Compose attempt follows a fixed sequence, all in the shell you were already using. Begin by removing the second tunnel client, the one started to read the new token. Put the old token back next, if an immediate fix isn't possible. Then deal with the cause; an `at capacity` message is covered by "The tunnel is at capacity". The retry begins at the first step of the switch, **Store the new token**.